Before a city library system attaches its own storage to a Claude-based catalog assistant, the developer lists everything in a typical request: a system prompt, search tools, a connection to an MCP server, a response schema, and a reader-level hint appended to each patron's question. Which parts could library staff read?

With Enterprise Frontier Safeguards (EFS), the customer's bucket receives Transcripts, readable copies of prompts and responses, for requests that lead to a Safety Case. Transcripts show Claude's responses, tool calls with their results, and user messages, including text the vendor adds to them, so the appended hint and search results are visible. On Claude Platform, Transcripts leave out the system prompt, tool definitions, MCP server definitions, and output schemas. Omission is not full protection: a customer who holds the bucket and sends requests might still infer added text, so secrets stay out of it.